The SaaS example for the contract-review skill in Anthropic's Small Business plugin ends its review with a disclaimer: "This is not legal advice. For binding decisions, consult an attorney." After that it reports that a redlined DOCX was exported, with the suggested contract changes marked in tracked-changes format. The file name consists of `contract-review-redline-`, a date and the `.docx` extension, and in the example it is `contract-review-redline-2026-05-01.docx`.